Priya is building an agent host that watches several upstream systems through Model Context Protocol (MCP) servers. She had started writing a long if/else chain that decides, for each server, how her app should receive updates. SEP-3415, the MCP Events extension (created 2026-10-05, status Final), describes in its non-normative client SDK guidance how the SDK makes that decision for her.

Each event type advertises a `delivery` list of the modes it supports. The SDK intersects that list with the modes Priya's client is configured to use, then picks by preference: webhook first, push second and poll last. If the event type lists only modes that her client cannot use, the SDK raises `NoCompatibleDeliveryMode`. That is the case her code has to handle, for example by configuring another mode or skipping that event type.